Keeping a product limited to its intended users is one of the goals Anthropic describes for organizations that let minors interact directly with products built on Anthropic's API(s). The measure suggested for this goal is an age verification system. It appears in Anthropic's Guidelines for Organizations Serving Minors as an example of the additional technical measures an organization may implement.